Swapping the hyphens of the reserved name `claude-code-plugins` for dots, giving `claude.code.plugins`, doesn't free the name for a Claude Code plugin marketplace. From v2.1.280 on, a trailing dot or any symbol except an underscore standing in for a hyphen is treated as the reserved name respelled. Existing registrations under such names no longer load, and new additions fail with `is another spelling of "<reserved>", a reserved marketplace name`.